Data processing and service level documents are routed to specific parts of other reviews in Anthropic's Commercial Counsel plugin. When an exhibit is titled Service Level Agreement or SLA, it becomes a note for the SLA section of saas-msa-review. A title reading Data Processing Addendum, DPA or Data Processing Agreement becomes a note for vendor-agreement-review's data protection section, whether the document stands alone or is an exhibit. These rules come from the routing table in `/commercial-legal:review`.